# Design note: expected HTTP responses for an MCP server used as a Claude connector

**Purpose.** This note records what each public URL of an MCP server should return so that Claude, on claude.ai or in the desktop app, can connect to it as a connector. The right status depends on the URL.

**The MCP endpoint only has to answer.** Probe it from a public network:

```bash
curl -i https://your-server.example.com/your-mcp-path
```

For this reachability test, `401` and `405` both count as healthy. The failing outcomes are a timeout and a refused connection.

**The registered URL is the final host.** A header-only request exposes redirects:

```bash
curl -sI https://your-server.example.com/your-mcp-path
```

A `3xx` that sends the client to a different host is a fault. The remedy is to register the redirect's target as the connector URL.

**Discovery documents have a stricter bar.** These are the well-known JSON documents that describe the server's OAuth setup.

| Path | Requirement |
|---|---|
| `/.well-known/oauth-protected-resource` | `200` with valid JSON |
| `/.well-known/oauth-authorization-server` or `/.well-known/openid-configuration` | `200` with valid JSON from either one |

Serving both paths in the second row is unnecessary, since a single one satisfies the check.

**Metadata content matters too.** A `200` alone does not finish the discovery check. Among other things, the authorization server metadata should advertise its code challenge method with this entry:

```json
{
  "code_challenge_methods_supported": ["S256"]
}
```